A birdwatching app's developer portal renders link previews for the Anthropic model documents it cites, printing a readable name taken from the last part of each URL. One preview shows a long string of letters and digits ending in `.pdf`, and the developer suspects a bad paste.

The link is correct. It belongs to the Claude Haiku 3.5 and Sonnet 3.5 System Card, Anthropic's detailed documentation of Claude Haiku 3.5 and Claude Sonnet 3.5:

https://www-cdn.anthropic.com/c7822cdc35ad788ec87e14b3a9d45010f1f86c38.pdf

Among the documents on the Claude Platform "Model cards" page, this is the only one that links directly to a PDF file on www-cdn.anthropic.com. Every other entry points to a www.anthropic.com address with the model or generation name in it. Since this URL names no model, the portal needs a hand-written label for it, using the card's title.